**Q: Which tools does Twinkle Hub expose, by exact name?**

Twinkle Hub exposes three tools, and its listing in the Claude marketplace on claude.com names them as follows:

- `discover_tools`
- `execute_tool`
- `inspect_tool`

The first name ends in the plural `tools`, while `execute_tool` and `inspect_tool` end in the singular `tool`. Twinkle Hub is an independent service that makes government and parliamentary open data queryable for the United States, the United Kingdom, Taiwan, Hong Kong, South Korea, Japan and Singapore.